**What is Tessera AI, and where does it fit among Claude products?**

Tessera AI is a partner product listed on the Claude Marketplace, in the agents and products part of the catalog, under the label "AI Enterprise Transformation" and marked as powered by Claude. Its listing describes it as a single AI platform that maps a company's entire digital estate, meaning the systems, code and data the company runs on. The stated aim of that mapping is to de-risk end-to-end enterprise transformation, the large projects in which a company changes or modernizes its core systems. That description and the claim about reducing risk come from Tessera AI's own marketplace listing.